**Attestation ends Friday and the renewal is blocked by a comment message. If I let it lapse, can I start fresh?**

*My thinking: it expires, the block disappears, and I attest again on the Security posture page in claude.ai.*

Letting it lapse won't unblock you, because the arrival of the end date does not end the refusal. A refused renewal leaves the end date where it was, so the attestation ends on Friday even if you are still waiting for an answer from your Anthropic account team.

The comment survives the lapse: Anthropic keeps storing the ended attestation and its comment. Clearing the attestation is what deletes the comment, irreversibly, so don't clear it to beat the deadline. These rules hold for both refusals, the comment your organization cannot see and the comment that couldn't be loaded.